**`betaRefusalFallbackMiddleware()` and the two streaming groups**

`betaRefusalFallbackMiddleware()` is TypeScript's client-side refusal fallback middleware (beta) for Claude. On streams it belongs with C#, Java, and Ruby, opposite Python, Go, and PHP. The credit token below is a value that a refusal can carry and that the middleware sends with the retry.

| While streaming | TypeScript, C#, Java, Ruby | Python, Go, PHP |
| --- | --- | --- |
| Refusal with no credit token, before any output | Returned to you | Retried |
| Fallback entry fields used on the retry | `model` and `speed` | All |